**Claude Haiku 5.5: adaptive only, on by default**

Claude Haiku 5.5 has adaptive thinking as its only thinking mode in the Claude API. Adaptive thinking is the extended thinking mode written as `thinking: { type: "adaptive" }`, and on Claude Haiku 5.5 it is on by default. The fixed budget parameter of older models, `budget_tokens`, is not accepted: sending it to Claude Haiku 5.5 returns a 400 error.